`ANTHROPIC_IDENTITY_TOKEN_FILE` gives the Anthropic SDK the filesystem path of the JWT used for Workload Identity Federation. The SDK opens that file lazily, at the moment of the token exchange, so a path that does not exist shows up as a file-not-found error on the first request. When that happens, check that the projected-token volume is mounted and that the variable's path matches the file's location.